Winning over most of the maintainers present at a meeting is not enough by itself to get a Model Context Protocol (MCP) Specification Enhancement Proposal (SEP) accepted. Anyone who abstains or is absent adds nothing to the votes in favor, and acceptance takes support from over half of the Core Maintainers. Emeritus members have no vote. The electorate is the current Core Maintainers, with the Lead Maintainers among them.